**Reading a `user_profile_not_billable` error**

`403 user_profile_not_billable` answers a Linked billing request under this combination of conditions: `disable_operator_only_auth` is on, the request comes from the operator service account alone with no customer access token, and it sets `bill_to: "user_profile"` for a linked customer. That setting allows only a customer's own token to bill them, so the request is refused. The customer's status doesn't reveal the problem, since it remains **Linked**. Watch your logs for the error. Linked billing is a beta feature of Claude Platform OAuth.